`anthropic-workspace-id` is a header in the Claude Platform on AWS curl request for List Workspace Rate Limits, the endpoint that returns a workspace's rate limits. Its value comes from the variable `$ANTHROPIC_AWS_WORKSPACE_ID`:

```bash
-H "anthropic-workspace-id: $ANTHROPIC_AWS_WORKSPACE_ID"
```

The header is sent in addition to the workspace ID in the URL and does not replace it. The path still reads `/v1/organizations/workspaces/$WORKSPACE_ID/rate_limits`.